Experimental MCP extensions have two layers of governance under SEP-2133, the Final Model Context Protocol extensions proposal created 2025-01-21. Each one MUST be associated with a Working Group or an Interest Group, and the maintainers of that group run the repository day to day. Above them, the core maintainers keep oversight of experimental extension repositories, which includes the power to archive a repository or remove it.